**`<component> path not found: <path>` in Claude Code**

`<component> path not found: <path>` is an error on the **Errors** tab of `/plugin` in Claude Code, and `commands path not found` is one example of it. It means that a component path in the plugin's manifest, `.claude-plugin/plugin.json`, points at nothing. The entry could be `commands`, `skills`, `agents`, or `hooks`, among others. Either correct the path or create the missing directory, and then apply the change in the session:

```
/reload-plugins
```